**I'm new to Projects. One of my tasks has to hit a database that only exists on my laptop. Do I have to do that part outside the project?**

No. Threads in a Claude Code project (Projects is in public beta) are cloud sessions by default, but you can ask Claude to run a particular task's thread on your own computer. That option exists for tasks that depend on something only your machine has: a local database like yours, a device emulator, or an API that sits behind your VPN.

When Claude starts the thread as a Remote Control session, the thread is a Claude Code session working in a folder on your computer. Connect that folder through Remote Control first, which takes Claude Code v2.1.302 or later. On Team and Enterprise plans, an Owner must also have Remote Control on for the organization.